**I set a spend limit on our 20-person marketing group in Claude Enterprise. That's the total the twenty of them share, right?**

No. A group spend limit in Claude Enterprise is applied to each member separately and does not cap the group's combined total. Every person in the group receives the same monthly limit, and each person's usage is measured against that amount individually. Your twenty marketers therefore have twenty separate allowances of the same size, and one heavy user doesn't draw down a colleague's allowance.

If you wanted one shared monthly amount for the whole group to draw from, the control for that is a pooled group budget, which works alongside each member's own limit. Note also that a member who has an individual spend limit follows that limit instead of the group's.